Exactly 100 rows come back every time a developer at a regional bus operator runs her first query for the organization's Claude events. The round number makes her suspect a hidden ceiling.

It is a default. The Compliance API Activity Feed returns up to 100 activities per response when no size is given, and the `limit` query parameter changes that. `?limit=1` fetches just the newest activity, and the highest accepted value is 5,000.

```bash
curl --fail-with-body -sS \
  "https://api.anthropic.com/v1/compliance/activities?limit=5000" \
  -H "x-api-key: $ANTHROPIC_COMPLIANCE_ACCESS_KEY" \
  -H "anthropic-version: 2026-10-21"
```

Even at 5,000, `limit` is a cap on one response and not a total. A page may hold fewer entries than requested, so she checks `has_more` and continues with `after_id` set to `last_id` until `has_more` is `false`.